**Programmatic tool calling on the Claude API**

Programmatic tool calling runs tool calls from code, so that only the filtered result enters the model's context. On the Claude API it suits chained tool calls whose intermediate results don't matter, since those intermediates would otherwise occupy the context as input tokens. The feature's documentation reports 24% fewer input tokens on agentic search benchmarks, together with a higher score. That figure is directional, and a project should confirm the effect on its own eval.